**`input_json_delta` events carry the tool input**

`input_json_delta` is the delta type that delivers a tool call's actual input when the Claude Messages API streams a `tool_use` content block. These events come in a series, and each one holds a `partial_json` field with a string fragment of the input. They follow the block's opening `content_block_start` event, whose `input` is `{}`. That empty object is a placeholder and holds none of the values that Claude is passing to the tool. The same sequence applies to standard tool-use streaming and to fine-grained tool streaming (`eager_input_streaming`).